**Reading a project's key-value labels**

A pair such as `{"cost_code": "CC-100"}` in a Claude Compliance API project record is a project tag: the text of the tag's key points to the text of its value. Getting no pairs back from `GET /v1/compliance/apps/projects/{project_id}` is not proof of an untagged project, because the map also comes back empty whenever tags aren't served for that project. These pairs appear in the response field called `tags`.